**Workload Identity Federation and when to set it up**

Workload Identity Federation is the Claude API authentication option to set up for code that runs in CI or on a server with an identity provider. In those environments it is used instead of a CLI sign-in. For local development the recommendation is different: sign in with the `ant` CLI, using this command.

```bash
ant auth login
```

These two are not the only ways to authenticate, since an API key is also supported.